**`inferenceCredentialHelper` in Claude Desktop on 3P**

`inferenceCredentialHelper` is a string key in the managed configuration of Claude Desktop on 3P (third-party mode), available since version 1.2581.0 and named "Helper script" in the app. Its value is the absolute path to an executable that prints the inference credential. The executable may also print headers, which the app adds to every model request. The key is consent required: by default, a value delivered by a bootstrap server applies only after the user approves it, unless machine-scoped device management set that server's address.